**Writing my chunk handler for Hardware Buddy folder push. I assume `n` in the chunk ack is the size of the chunk I just received?**

No, it is the number of bytes written so far. When the Claude desktop app pushes a dropped folder to a Hardware Buddy device over Bluetooth LE, each file follows this exchange:

```
desktop:  {"cmd":"file","path":"manifest.json","size":412}
device:   {"ack":"file","ok":true}
desktop:  {"cmd":"chunk","d":"<base64>"}
device:   {"ack":"chunk","ok":true,"n":<bytes_written_so_far>}
          ...repeat chunk until file is done...
desktop:  {"cmd":"file_end"}
device:   {"ack":"file_end","ok":true,"n":<final_size>}
```

The `file` command announces the `path` and `size`, and you ack it without needing a count. Chunks repeat until the file is complete, each acked with the running byte count in `n`. The ack for `file_end` reports the file's final size in `n`.